A QA lead asks how her team will know when a rewritten module is finished, given that the old one has no tests. In the `modernize-transform` command of the Code Modernization plugin, Step 1 writes characterization tests first, and these tests define "done".

Claude spawns the test-engineer subagent, which reads the legacy source and encodes every observable behavior as a test with concrete input and expected output derived from the legacy logic. Tests go in `modernized/$system/$module/src/test/`. Each names the `RULE-NNN` id or ids it pins, taken from `analysis/$system/BUSINESS_RULES.md`, in its name or a one-line comment so the trace can find it. No credential from legacy code becomes a fixture: tests use fake same-shape values and read anything live from environment variables. Claude shows the user the test file and needs a yes before going on.